**Comparison: the four features introduced with Claude Sheets' general availability**

Claude Sheets is the spreadsheet that Claude builds when asked in a chat. When Anthropic announced its general availability, it named four features that users could now also use: connected sheets, dynamic sheets, custom visuals and walkthroughs. Each addresses a different task.

| Feature | What the user does | What the user gets |
|---|---|---|
| Connected sheets | Fills a tab from a connector | A tab that refreshes with a click, with no need to export the data again |
| Dynamic sheets | Moves sliders in a model | A way to test scenarios and to trace any number back to its formula |
| Custom visuals | Describes a chart | The chart, right on the grid |
| Walkthroughs | Takes a tour led by Claude | A step-by-step pass through a large sheet |

The four can be told apart by the question that each one answers. Someone tired of repeating an export wants connected sheets. A person asking what happens under another scenario, or where a figure came from, wants dynamic sheets. If the need is a chart and the user can say in words what it should show, custom visuals fit. For a reader facing a big sheet who wants Claude to go through it one step at a time, the feature is walkthroughs.